`agent_toolset_20260401`, the built-in toolset of Claude Managed Agents (beta), counts as one entry in an agent's `tools` array, which holds at most 256. A wrapped MCP server is counted differently: every tool declared as a custom tool takes its own entry. In this Python list, where `to_custom_tool` is your function mapping an MCP tool to a declaration, a server listing 40 tools brings the total to 41 entries:

```python
tools=[
    {
        "type": "agent_toolset_20260401",
        "configs": [
            {"name": "web_search", "enabled": False},
            {"name": "web_fetch", "enabled": False},
        ],
    },
    *[to_custom_tool(tool) for tool in listed.tools],
]
```